# Worked Example: From a Production Question to a Muted Monitor in Bronto

This example follows an engineer using the Bronto connector, which gives Claude direct access to live telemetry in the Bronto observability platform. The scenario is illustrative, and the capabilities come from Bronto's Claude marketplace listing.

**The question.** The engineer notices slow responses and asks Claude in plain words what has been happening in production this afternoon. She writes no query syntax. Bronto's listing says Claude proceeds as an engineer would: finding the relevant datasets, inspecting schemas and field values, building precise filters, and then searching raw events or rolling them up into trends and percentiles.

**Keeping the view.** One percentile trend shows the slowdown clearly, so she asks Claude to save it for the team. The connector can create saved searches with tags and custom visualizations, and views can be stored as timeseries, top-lists, tables or geomaps. She picks a timeseries. Claude can later find that saved search and re-run it.

**Catching it next time.** She then asks Claude to turn the query that exposed the problem into a monitor, so that a recurrence is caught automatically. The connector creates threshold monitors and no-data monitors, each with an optional AI investigation prompt. She chooses a threshold monitor.

**Adding a playbook.** Claude can also attach an investigation playbook that runs when the monitor fires. In the listing's words, the aim is that "on-call starts from a diagnosis rather than a blank page."

**Review.** The new monitor pages nobody yet. Monitors made through the Bronto connector are always created muted, so nothing pages anyone until she has reviewed it in Bronto.